**Turning a repeated email chore into one click**

Someone using Anthropic's Email Agent Demo may want a recurring task, such as forwarding bug reports to an engineering team, to run with one click in the chat. The demo handles this by generating a TypeScript action template tailored to that user, which executes the email operation when clicked. The skill that writes these templates is named `action-creator`. It is defined in the GitHub repository anthropics/claude-agent-sdk-demos at the path `email-agent/agent/.claude/skills/action-creator/SKILL.md`.